With a release due tonight, Omar hits his plan limit in Claude Code and can't afford to guess how long he is blocked. Two commands cover his situation.

```text
/usage
/usage-credits
```

`/usage` shows his plan limits and when they reset, which tells him whether waiting is realistic. `/usage-credits` is the route to additional usage, and what it does depends on the plan. On Pro, Max, and Ultra it lets him buy additional usage himself. On Team and Enterprise it requests that usage from his admin, so if Omar is on his company's Team plan, the command sends a request and doesn't make a purchase.

If he reaches limits regularly, upgrading the plan gives higher base limits, and claude.com/pricing is where to look for that.